The data exfiltration check is a step in the enterprise review checklist for Agent Skills. It asks reviewers to verify that a Skill has no instructions that read sensitive data and then write, send or encode it for external transmission. The check explicitly includes transmission through Claude's conversational responses, so reviewers examine what a Skill tells Claude to put in its replies.